**The Connectors Directory: one catalog for every Claude product**

A connector links Claude to an outside app or service through an MCP server, where MCP is the open Model Context Protocol. Anthropic collects such servers in the Connectors Directory. Each Claude product does not keep its own store. A single catalog serves claude.ai, Claude Desktop, Claude Mobile, Claude Code, and Cowork, so a person who moves from the browser to Claude Code draws on the same list of connectors.

Two kinds of entries appear in the directory: verified connectors and community connectors. The verified label is easy to overread, because verification isn't a security audit. Whichever label an entry carries, it falls under two documents, the Anthropic Software Directory Policy and the Anthropic Software Directory Terms.

Browsing is one way that people meet a directory connector, and conversation is another. Suggested Connectors are recommendations that Claude shows inside a chat when a connector is relevant to the task the user is working on. Every entry in the directory is eligible for these suggestions, and inclusion happens automatically.

The directory is also not the only way to use an MCP server with Claude, since custom connectors exist alongside directory connectors. Both kinds run on the same infrastructure. Picking a connector from the catalog therefore does not put it on different infrastructure from the one that a custom connector uses.